**When "Updated" appears in a Claude for Manufacturing dashboard header**

"Updated" is a conditional label in the Claude for Manufacturing artifact style guide. It is printed in a live dashboard's header only on a page that was published in that run. If the same page is offered in the conversation instead, its header reads *Generated [timestamp] · data as of [timestamp]*. The guide cites `live-dashboard.md` for this rule. Both forms keep the "data as of" time, which reports how fresh the underlying data is.